**Advanced modules in Electron Meeting Embed**

Electron Meeting Embed, the use case in the partner-built Zoom plugin for Claude that embeds Zoom meetings in a desktop Electron app, treats advanced Meeting SDK modules as optional. The modules it names are raw data, webinar and whiteboard. Enabling them is step four of its five-step typical flow, so they are turned on as needed once the app has joined or started the meeting and bound its controllers.